**A recurring report that ignores a newly added service**

Each Friday, Claude posts a campaign summary in Lena's marketing channel on a schedule she set up months ago. Her admin has since given the channel a connection to the team's analytics service. New threads use it, but the Friday summary still lacks it, and Lena has been adding those figures by hand.

In Claude Tag, which is Claude working in Slack, a connection is access to a service that an admin adds. For an ordinary thread that predates a connection, a person can ask Claude to use the service by name or start a new thread. For a scheduled job that is missing a connection, the fix is to edit or recreate the schedule.

Lena should edit her Friday schedule, or create it again. She can also confirm the channel has the service by asking `@Claude what can you access from this channel?` in a new thread.